A craft brewery keeps years of batch notes, and its Go developer wants Claude to search them. She would like to write the search as an ordinary function that receives a typed argument, with no hand-written unpacking of Claude's request.

The Claude Go SDK covers this with a runnable tool for its tool runner, a beta helper that executes tools automatically. `toolrunner.NewBetaToolFromJSONSchema` takes a name, a description and a handler, and it returns two values: the tool and an error.

```go
searchDocuments, err := toolrunner.NewBetaToolFromJSONSchema(
	"search_documents",
	"Search documents for relevant information.",
	func(ctx context.Context, input SearchDocumentsInput) (anthropic.BetaToolResultBlockParamContentUnion, error) {
		return anthropic.BetaToolResultBlockParamContentUnion{
			OfText: &anthropic.BetaTextBlockParam{
				Text: fmt.Sprintf("Found 3 documents matching: %s", input.Query),
			},
		}, nil
	},
)
if err != nil {
	log.Fatal(err)
}
```

The handler gets a context plus the typed `input`, and it hands back a `BetaToolResultBlockParamContentUnion` and an error.